**Q: How can I confirm that CORS is what's blocking a request in the Claude Office add-in?**

Open the browser devtools inside the Office taskpane, where the add-in makes its fetches. On Windows, right-click and choose Inspect. On Mac, attach through Safari's Develop menu. Then find the request in the Network tab.

A CORS block has a recognizable signature: the request shows as failed with no response body, and the console has an error naming the origin. The claude-for-msft-365-install bootstrap guide points to devtools for this, and notes that the add-in's own logs don't tell you why a response was blocked. The origin that responses must allow is `https://pivot.claude.ai`.